After locking down Claude Desktop on third-party (3P), a network engineer still sees laptops reach `downloads.claude.ai` whenever someone starts a session. She used the standard installer, has no Enterprise Admin Console or optional features, and has turned off all six connections to Anthropic:

- Crash reporting: `disableEssentialTelemetry` set to `true`
- Product analytics: `disableNonessentialTelemetry` set to `true`
- Icons, previews, and widgets: `disableNonessentialServices` set to `true`
- Auto-updates: `disableAutoUpdates` set to `true` (on Linux, also keeping Anthropic's apt repository off the device)
- Model catalog: `modelCatalogEnabled` set to `false`
- Web Fetch domain check: `skipWebFetchPreflight` set to `true`

The traffic is expected. With the standard installer, the app downloads the VM workspace bundle and the Claude CLI binary from `downloads.claude.ai` at session start, and this is the only remaining Anthropic-operated egress. She should allow that host along with her inference provider, the only other required egress.